`order=asc` flips the default ranking of Claude's Usage and Cost Analytics API, which is in beta. Without it, rows are sorted by the `order_by` metric with the largest value first, and the ranking is computed across the whole requested range. Adding it brings the smallest values to the top. The query string below, sent to `GET /v1/organizations/analytics/usage`, lists models starting with the one that produced the fewest output tokens:

```text
group_by[]=model&order_by=output_tokens&order=asc
```